**How access to the Security posture page in claude.ai is resolved**

Three sources of access exist for this page, and they are ranked. First come **Owner**, **Primary owner** and any custom role with **Owner access**. Second is **Can manage**, and third is **Can view**. The last two are settings in the **Security posture** row on a custom role's **Admin permissions** tab, and a custom role counts only for a member whose role type is **Custom**. When several sources fit one member, the earliest in that ranking decides what the member can do.

The lowest rank shows why the order matters. On its own, **Can view** permits seeing the page, with all the comments an Owner would see, and permits no attesting, no clearing of attestations and no turning the page off and on. A member who has **Can view** and also **Can manage** is treated as having **Can manage**, so the read-only setting takes nothing away.

Two conditions sit ahead of the ranking. Security posture must be available to the organization, or no role opens the page. The role must also be held in the organization in question. This applies to every source of access, so a role in the parent organization does not count, whichever role it is. A member left with no qualifying source cannot see the page at all.

In some organizations the ranking shrinks to its first entry. Those on a HIPAA-ready Enterprise plan do not have the **Security posture** row, which removes both **Can manage** and **Can view**. Wherever the row is absent, access comes only from **Owner**, **Primary owner** or a custom role with **Owner access**.